A bookkeeper for a real estate investor is budgeting for two Delaware holding vehicles, an LLC and a limited partnership. She wants to know whether either must send the state a yearly report and what each will owe.

The entity-compliance skill in the corporate-legal plugin of Anthropic's anthropics/claude-for-legal repository gives parallel answers. According to the skill, neither a Delaware LLC nor a Delaware LP is required to file an annual report, but each owes a flat $300 annual tax due June 1. For LLCs it cites 6 Del. C. § 18-1107(d), marked "[verify current fee and date]". For LPs it cites 6 Del. C. § 17-1109, marked "[verify current]". Because requirements and due dates can change, the skill says to confirm deadlines with the registered agent or the relevant Secretary of State before relying on them.